**Watching one thread of a Managed Agents session on Amazon Bedrock**

An application running Claude Managed Agents (beta) on Amazon Bedrock may need to follow what happens in one particular thread of a session. For that purpose it opens a server-sent event stream for the thread by sending a GET request to `/anthropic/v1/sessions/{session_id}/threads/{thread_id}/stream`. The Claude API calls this operation Stream Session Thread Events, and every event it returns comes from that single thread's stream.